**My plugin was listed before the developer portal existed. Is it going to disappear if I do nothing? And why would I bother moving it?**

It won't disappear. A listing submitted to Anthropic's directory before the developer portal (claude.ai/directory/manage) existed stays as it is. The reason to move it is to get three things that the portal adds:

- New versions, which the directory scans and, once they're published, serves to the people who have your plugin
- A status for each submission
- Usage figures for a published plugin

If you submitted through the earlier Claude Console form, which is no longer supported, the move starts from **Plugin submissions** in the Claude Console.